**A share path that worked before the upgrade**

An IT administrator named Hana upgrades her team's Claude Code installs. A developer then reports that Claude used to reach files in his locally stored checkout through a network-share spelling, and now those writes are refused.

The change dates to Claude Code v2.1.217. Before that version, the worktree-isolation guard compared path text only, so addressing a file inside the checkout through a UNC path (such as `\\server\share\file`) or a `/net` automount path wasn't blocked. The guard's job is to keep writes and commands from reaching the shared (main) checkout.

From v2.1.217 on, when the session's checkout is on a local disk, the guard blocks such a path because it can't verify that the path stays out of the shared checkout. Hana can tell the developer that Claude usually retries with the local, plainly-spelled path that the message requests.